**The folder is literally named "test" and I never tuned prompts on it directly. Doesn't that make it my holdout?**

The label doesn't decide it; the use does. In an eval-driven cost search for a Claude app, any split whose score picks the winner each round is a selection set, meaning data that took part in choosing the result. If you kept or discarded candidates by their score on that folder, it is not a holdout, whatever it is called.

For the headline number, pre-register confirm runs: decide on them in advance and report their result, not the per-round selection scores. Expect scores to shrink from train to holdout, because selections made on the data that chose them overstate the win.